A Ruby loop that waits for a Claude API Message Batch status to equal the string `"ended"` keeps waiting even after the batch has finished. The cause is the data type: the Ruby SDK returns batch statuses and types as Symbols, and a Symbol doesn't equal a String. Comparing `processing_status` with `:ended` fixes the check.

```ruby
current = client.messages.batches.retrieve(batch.id)
puts "finished" if current.processing_status == :ended
```